A logistics analyst learning Claude on Google Cloud's Vertex AI wants to know why a short date question produced several exchanges in his server log instead of one. The multi-turn tool example in the Claude Academy course on Claude with Vertex AI traces the same kind of exchange.

The user asks, "What day is 103 days from today?" Claude responds with a tool use block, a request for the server to run a function, naming `get_current_datetime`. The server calls that function and returns the result. Claude still needs more information, so it requests `add_duration_to_datetime`. The server calls that function too and returns its result. Only at this point does Claude have enough information to provide the final answer.

The order follows from the question: 103 days can be added only once today's date is known, so the two tool requests come one after the other.